Promptless, the documentation plugin for Claude, has four tools with "suggestion" in their names: `search_suggestions`, `get_suggestion_diff`, `update_suggestion` and `close_suggestion`. Its tool list on the Claude marketplace also contains `request_changes`. Going by the names, the four suggestion tools cover searching suggestions, getting a suggestion's diff, updating a suggestion and closing one, and `request_changes` is a separate entry in the same list.